# The Four Build Paths in the build-connector Skill

Anthropic's Small Business plugin, published in the GitHub repository anthropics/knowledge-work-plugins, includes a skill called build-connector for connecting a business's tools to Claude. The skill lists four ways to make a connection, called build paths, and ranks them by preference:

1. An existing Claude connector or MCP server
2. A Zapier connection
3. A scheduled export
4. A screen-level workaround

The ranking follows one instruction: "Prefer the boring one — the owner cannot debug a clever integration that fails in November."

An existing connector or MCP server is always the first choice, provided one appears in the Claude connector directory (or the MCP registry) and covers what the owner needs. The skill gives three reasons. Someone else maintains it, it survives changes to the vendor's API, and it contains nothing custom to break. The work consists of installing it, authenticating and verifying its scope, which usually takes minutes.

When the directory has nothing, the build path is Zapier, as long as the tool is among Zapier's 8,000+ apps. The mechanics are kept in a separate file, `use-zapier.md`. The skill considers Zapier a good fit for needs of the form "when a work order is created, do X," since Zapier handles the trigger and the plumbing. It considers Zapier a poor fit for bulk historical pulls and high-volume work, because billing is per task.

One option is missing on purpose. The skill states, "There is no direct-API build path." A clean, documented REST API does not change this, and Claude is told not to hand-build a connector against it. Such code would belong to the business, along with its token plumbing, rate limits and silent vendor changes, and nobody there would maintain it.